**Q: Our log collector pulls everything from Anthropic's Compliance API Activity Feed. What label marks the rows where an Anthropic employee opened our content?**

Look for the activity type `anthropic_access`. That type belongs to Access Transparency, the feature that records human views of your covered content by Anthropic personnel, and it appears once the feature is enabled for your organization or workspace. To request only those rows, send a GET request to the activities endpoint with the `activity_types[]` query parameter:

```
GET https://api.anthropic.com/v1/compliance/activities?activity_types[]=anthropic_access
```

Automated processing such as model serving and safety classifiers doesn't produce `anthropic_access` activities, so each row of this type stands for access by a person.